An architecture firm has a spare Mac mini and wants it to host a drawing-review agent that remembers house drafting standards. The developer tries `sudo mkdir -p /mnt/memory`, and the command fails even with `sudo`.

Memory stores in Claude Managed Agents self-hosted sandboxes (beta on the Claude API) are downloaded by the firm's worker process into `/mnt/memory`. On macOS the root volume is read-only, so `mkdir` can't create `/mnt`. The route around this has two parts, and both need administrator rights:

1. Create `/System/Volumes/Data/mnt/memory` on the data volume, which is writable.
2. Add a line to `/etc/synthetic.conf` so that macOS creates `/mnt` as a symbolic link to `/System/Volumes/Data/mnt`.

Once the link exists, `/mnt/memory` resolves to the writable directory. Anthropic tested this setup on macOS 26.7.1 with the `ant` CLI worker.